**What about events that happen while history is loading? (Ruby SDK)**

Paging through the past events of a running Claude Managed Agents (beta) session takes time, and the session can produce more in the meantime. A live stream delivers only what occurs after it opens, so a reconnecting Ruby client opens it ahead of the history request and lets those fresh events wait there. The resulting order is `stream_events`, then `list` with `auto_paging_each`, then `stream.each`. Recorded event IDs let the tailing loop skip anything that the history already contained.

```ruby
stream = client.beta.sessions.events.stream_events(session.id)
client.beta.sessions.events.list(session.id).auto_paging_each { |past| seen_event_ids << past.id }
# begin stream.each only after this listing finishes
```

Here `seen_event_ids` is a `Set` created earlier.